**Q: We run on Claude Platform on AWS and are also looking at Google Cloud. Is the remote MCP server feature GA anywhere, and does it limit which model or API we pick?**

The feature is the MCP connector, which links Claude to remote Model Context Protocol servers, and it is not generally available: its status is beta on every model.

For your two platforms the coverage is the same as on the Claude API. On the Claude API, Claude Platform on AWS, and Claude Models on Google Cloud (Anthropic managed), the connector is offered in beta for all models. On each of those three, you can use it through the Messages API and through Managed Agents, and both routes carry the beta status.